`ZoomCCInterface.releaseZoomCCService(...)` releases a Zoom Contact Center service in the cleanup pattern of the partner-built Zoom plugin's Android examples (anthropics/knowledge-work-plugins). The pattern calls it inside `onDestroy()` once for each identifier that was used at init: `chatEntryId`, `videoEntryId` and `callbackApiKey`. After the three releases, it calls `super.onDestroy()`.

```kotlin
override fun onDestroy() {
    ZoomCCInterface.releaseZoomCCService(chatEntryId)
    ZoomCCInterface.releaseZoomCCService(videoEntryId)
    ZoomCCInterface.releaseZoomCCService(callbackApiKey)
    super.onDestroy()
}
```